One stored secret runs every organization chore at a laundromat payment kiosk company. The developer now wants that same secret to set up machine identities for build jobs and to bring new colleagues into the Claude Console organization.

The Claude Platform Admin API accepts three credentials: a Console Admin API key, an access token with the `org:admin` scope, and a personal or service account key scoped to the organization. They don't all open the same endpoints. The service-account, federation-issuer and federation-rule endpoints take only the `org:admin` access token. In a Claude Console organization, sensitive actions such as inviting a member also take only that token by default.

Both new tasks therefore call for the access token, sent in the `authorization: Bearer` header. A user with the admin role can obtain one interactively with the `ant` CLI, and non-interactive workloads mint it with Workload Identity Federation.